**Code review: describing a web image with the Claude API in Python**

A teammate submitted a script that fetches a JPEG from a link and asks `claude-opus-5-5` to describe it through the Anthropic Python SDK. The review compares it with the Claude Cookbook image tutorial of March 3, 2024. The submitted download read:

```python
image_response = httpx.get(IMAGE_URL)
IMAGE_DATA = base64.b64encode(image_response.content).decode("utf-8")
```

**Comment 1.** Add `follow_redirects=True` to the `httpx.get` call, as the tutorial does when it downloads an image that is available only by URL.

**Comment 2.** Nothing checks whether the download worked. If the server returns an error page, this code base64-encodes that page as if it were the picture. Call `raise_for_status()` before encoding so that the failure is loud.

**Comment 3.** The encoding line is correct. It yields the string that belongs in a base64 image block, the same block shape used for local files.

**Comment 4.** For the message, follow the tutorial's order: the image block first, then a text block with the instruction. To print the answer, join only the blocks of `response.content` whose type is `"text"`.

The revised script:

```python
import base64
import httpx
from anthropic import Anthropic

client = Anthropic()

image_response = httpx.get(IMAGE_URL, follow_redirects=True)
image_response.raise_for_status()
IMAGE_DATA = base64.b64encode(image_response.content).decode("utf-8")

message_list = [
    {
        "role": "user",
        "content": [
            {
                "type": "image",
                "source": {"type": "base64", "media_type": "image/jpeg", "data": IMAGE_DATA},
            },
            {"type": "text", "text": "Describe this image in two sentences."},
        ],
    }
]

response = client.messages.create(model="claude-opus-5-5", max_tokens=2048, messages=message_list)
print("".join(block.text for block in response.content if block.type == "text"))
```